**How many Claude Code sessions to run at once**

Three to five Claude sessions running side by side is the setup that Anthropic's Claude Code team credits with the largest productivity gain. The sessions do not share one working area: every one of them gets its own isolated git worktree. Support for this arrangement comes with Claude Code itself, as native git worktree support.